`end_turn`, `stop_sequence` and `max_tokens` are three values of the `stop_reason` field in a Claude API Messages response. The value `end_turn` says that Claude finished its response naturally. With `stop_sequence`, generation ended because a custom stop sequence was hit. A `max_tokens` value reports that the output reached the request's `max_tokens` limit, and the remedy is either to increase that limit or to use streaming.